An auction house lists about forty lots each week through a desktop cataloging program. Its agent gets the one-line request "add the new lots" and fills in the form differently every time. It also regularly trips over the same duplicate-title warning.

For the Claude API's computer use tool (`computer_toolset_20260801`, on models such as Claude Opus 5.5), three prompting practices apply:

- **Define the task well and spell out each step.** For example: open New Lot, enter the title, enter the estimate, save.
- **Show success.** Since the task repeats, the prompt should include example screenshots and tool calls from a run that ended correctly.
- **Put known trouble in the system prompt.** Explicit tips for issues that keep coming back, or instructions for tasks known in advance, go in `system`.

```text
If a duplicate-title warning appears, add the lot number to the title and save again.
```